An analyst at an online furniture store needs a monthly chart of tokens and dollars for the product-description generator, which runs on Claude Models on Google Cloud (Anthropic managed). An older script of hers calls `GET /v1/organizations/cost_report`.

That legacy cost report doesn't exist on this platform. What is available are the beta usage and cost analytics endpoints, `GET /v1/organizations/analytics/usage` and `GET /v1/organizations/analytics/cost`, and the legacy usage report, `GET /v1/organizations/usage_report/messages`.

All of them are called through the organization-level base URL with Google Cloud credentials. Her identity should hold `roles/claude.admin`, the only predefined role that grants their permissions. For dollars she uses `/analytics/cost`; with curl, each analytics request needs the header `anthropic-beta: analytics-usage-cost-2026-08-24`.